A macOS user who wants Claude to work with the Notes app, whether to write a new note, read what an existing one says, change a note or see which notes exist, can find an extension for that purpose in the Claude marketplace on claude.com. Creating, reading, updating and listing notes are the abilities that its entry describes. The extension is called Read and Write Apple Notes.